Holding a Microsoft Entra token is only the first half of the job for a federated Azure workload. Its calls to Claude are made with a different credential, an Anthropic access token that begins with `sk-ant-oat01-`. The workload obtains this credential while it runs, by exchanging the Entra-issued token for it. In Claude API Workload Identity Federation (WIF), that exchange takes place at `POST /v1/oauth/token`.